**Q: Once someone logs in to my app with Claude, I can run Claude API calls on their account and they pay for it, right?**

No. With Sign in with Claude (a beta feature), the user's approval gives your app identity details: an account identifier and, if you ask for them, an email address and name. That approval doesn't allow your app to use Claude on the person's behalf, and it doesn't allow you to bill them.

If your goal is for customers to pay for the Claude usage in your product, the feature you want is Linked billing. It is separate from Sign in with Claude, so adding the sign-in option doesn't give you that payment arrangement.